Two tickets sit open for a marathon-coaching app on Claude Fable 5.2. One asks to keep chats alive while a history-editing bug is repaired. The other asks for a log line whenever a move to another model discards earlier reasoning. A single beta header, `thinking-binding-controls-2026-08-01`, covers both.

For the first ticket, the header permits setting `prefix_mismatch_behavior` to `"drop_block"`. A `thinking` block whose preceding `system` prompt, `tools` or messages changed is then dropped, and the request continues without that reasoning where the default `"error"` would return a 400. This is a stopgap, as dropping blocks can raise output tokens.

For the second ticket, the header makes `input_transformations` list every thinking block that the API dropped because the new model can't read it. Each such entry carries `reason: "model_binding_mismatch"`, which the app can write to its logs.